**Do any of the email options on a self-hosted Claude Managed Agents server come pre-filled? I want to know what I can skip before writing the YAML.**

Only the port has a default. The server, which uses email to send risk detection alerts, has seven email-related settings:

| Setting | Default |
| --- | --- |
| `mail.host` | None |
| `mail.port` | `587` |
| `mail.from` | None |
| `mail.recipients` | None |
| `mail.username` | None |
| `mail.password` | None |
| `console.url` | None |

Three of them are required for email: `mail.host`, `mail.from` and `mail.recipients`. Skip `mail.port` if your SMTP server listens on 587. Skip `mail.username` and `mail.password` together if it needs no sign-in. You can also leave out `console.url`, but the alerts then contain no link.